Finding `../` in an Agent Skill signals path traversal, and it sits alongside two related warning signs: glob patterns that match broadly and paths that lead outside the Skill's own directory. Any of these might result in access to unintended data. Enterprise admins vetting a Skill group the three under filesystem access scope, a risk indicator whose concern level is Medium.